Stuck with an old Amazon S3 bucket that Anthropic won't let go of, a developer at a customer-facing trivia app considers a shortcut: delete the IAM roles so that Anthropic simply can't get in.

That shortcut skips a step. The bucket was customer-owned storage for Enterprise Frontier Safeguards (EFS), in beta, and deleting its storage destination is how Anthropic's use of a **Draining** bucket (one that a workspace used earlier) normally ends. On Claude Platform, the delete is available only if Anthropic's records show that the organization uses Claude for internal tools alone. On Claude Platform on AWS, it is unavailable once a workspace has used the destination.

An organization that can't delete the storage destination should talk to its Anthropic account team first and remove Anthropic's access only after that conversation. Until then, the roles stay.